**Q: Does `defer_loading: true` switch an MCP tool off? I saw it in a teammate's Claude request and couldn't tell how it differs from disabling.**

No, these are two separate booleans. In the beta MCP connector for the Messages API, an `mcp_toolset` configures a remote server's tools, and both its `default_config` (whole set) and its `configs` (per tool) support the same pair of fields.

`enabled` controls whether the tool is enabled, and it defaults to `true`. `defer_loading` defaults to `false`; when it is true, the tool's description isn't sent to the model initially. It is used with the tool search tool, which searches across large tool sets.

```json
{
  "type": "mcp_toolset",
  "mcp_server_name": "example-mcp",
  "default_config": { "defer_loading": true }
}
```

Every tool here remains enabled, with its description held back at first.